**Q: Existing user has ana@example.com. Someone now arrives via Sign in with Claude with that same email. Does Claude merge them, or do I?**

You do. With Sign in with Claude, which is in beta, matching and merging accounts is the developer's decision. Claude, acting as the OpenID Connect provider, gives your app an ID unique to your app, and your app can ask for the person's name and email address.

Be careful about the email: only treat an address as verified if Claude marks it as verified. If ana@example.com arrives without that mark, a matching string doesn't show that the newcomer controls the address, so your merge logic should handle it as unverified.